Language tutor and part-time developer Yuki has a pronunciation exercise that runs inside Claude. She wants to hide the record button when recording isn't possible, instead of letting learners click and get nothing.

An MCP App view, one rendered instance of the app's UI, can ask which device features Claude granted it. In the view's script, after `app.connect()` resolves, Yuki reads the sandbox permissions:

```js
await app.connect();
const permissions = app.getHostCapabilities()?.sandbox?.permissions;
```

Each key in the result is a granted feature. This check is useful because a view can't use the camera, microphone, location or clipboard write when Claude allows an embedded site's origin for it, whatever `_meta.ui.permissions` requests.

Claude on mobile doesn't report these features, so the check gives Yuki no answer there.